**Checking that a consent prompt really comes from Anthropic**

Before approving Microsoft Graph consent for Claude's Office add-ins, an admin should compare the prompt with known values, and the same check applies to the resulting enterprise application in the tenant. The application (client) ID should be `c2995f31-11e7-4882-b7a7-ef9def0a0266`, the publisher should be Anthropic, PBC, marked as a verified publisher, and the supported account types should be accounts in any organizational directory. These belong to one multi-tenant Microsoft Entra application that serves the admin consent link as well as Nested App Authentication (token brokering by the Office host). Its display name is Claude for Office.